Moving a Claude Agent SDK agent from Docker to Modal or Kubernetes leaves its callers' requests unchanged when every host speaks the same interface. In the Claude Cookbook's Python research agent deployment, a liveness check goes to `GET /health`, which answers 200 with `{"status": "ok"}`. A message for a conversation goes to `POST /sessions/{session_id}/messages`, which answers 200 with a `text/event-stream` carrying Agent SDK messages. These two routes, implemented without authentication in `hosting/server.py`, form the contract that every tier of the "Hosting your agent" recipe conforms to.